The `/claude-api build-eval` workflow sets three levels of reuse for an existing eval of a Claude application, based on trust. Full trust means both the audit of its cases, runner and grader and the eval's owner accept it; the eval then becomes the starting point and its grading is reused. Partial trust, where only the inputs hold up, means keeping the inputs and rebuilding the grading. An untrusted eval is treated as one source of inputs among several.